**We just upgraded self-hosted Claude Managed Agents from 0.18.0 and want to keep the no-data-loss way back open. What should we avoid doing?**

Two events make releases 0.18.0 and earlier refuse the migrated database, which leaves restoring a backup as the rollback method and loses everything written since that backup started.

1. An agent starts a dynamic workflow run. A run that fails counts too. To prevent a first run, set `workflows.enabled` to `false` now.
2. All of your servers have the `skills.store` setting at the same time. Removing the setting later doesn't undo the effect.

Either event is enough by itself. If one has already happened, plan on a restore instead of a redeploy.